**Q: Claude Motion is a text-to-video model, right? It generates footage and presenters?**

No. Claude Motion doesn't use a video generation model, so there is no generated footage and there are no AI-generated people. Claude writes code that animates your own text, charts, shapes, and images, and the resulting animation plays like a short video. Because the animation is code, you can change any word, number, or timing in it. If a figure in an animated chart needs correcting, for example, that number can be edited. Anthropic, which announced Claude Motion in beta on October 8, 2026, describes it as built for explaining your own work.